**What happens if old Opus prompts move over unchanged?**

*Is there any data on carrying Claude Opus 4.8 prompts to Claude Opus 5 as they are, versus cleaning them up first?*

Anthropic measured that migration on a support-desk evaluation. Left unchanged, the prompts written for Claude Opus 4.8 cost more per ticket on Claude Opus 5, and accuracy stayed where it was.

Anthropic then ran a prompt audit over those same prompts. The audit is the `/claude-api prompt-audit` command in Claude Code, which finds text written for a different model and proposes edits. With audited prompts, Claude Opus 5 was cheaper than with the unaudited ones and also more accurate, and the gain was outside the noise.